To debug a memory problem, Lucía, a C programmer at a company on the Team plan, has her own Claude Code plugin set a variable that would preload a shared library into the processes Claude Code starts. The write is refused by name.

The refusal comes from sec-default, the security mod built into Claude Code that sits outermost for Team and Enterprise organizations. At the `env.set` event it pins, on every build, ten variables that can load code into a child process the engine starts: `LD_PRELOAD`, `LD_LIBRARY_PATH`, `LD_AUDIT`, `DYLD_INSERT_LIBRARIES`, `DYLD_LIBRARY_PATH`, `DYLD_FRAMEWORK_PATH`, `BASH_ENV`, `ENV`, `ZDOTDIR` and `NODE_OPTIONS`.

Pinned means that a caller in the `user` tier, where personally installed plugins like Lucía's run, is refused when it sets or unsets the variable. A write by an organization's `prepend` or `append` plugin, or by a built-in, continues past the user tier.